Copying a Claude model name from a coworker's notes into a veterinary clinic's appointment bot produced an HTTP 400 error from Amazon Bedrock. The error said on-demand throughput isn't supported and asked for an inference profile. The developer now needs the identifiers that work from the region where the bot runs.

On Bedrock's `bedrock-runtime` endpoint, a Claude model is normally called by its inference profile ID: a routing prefix, a period and the base model ID, as in `global.anthropic.claude-opus-5-6`. The AWS CLI prints the profile IDs that are callable from one region:

```bash
aws bedrock list-inference-profiles --region us-west-2
```

Swap `us-west-2` for the bot's own region, since the listing describes what can be called from the region named in the command. The developer then picks a Claude profile ID from the output and passes it as the model.